**Q: My CNI enforces NetworkPolicy, so a Claude Managed Agents sandbox can't talk to anything on its own node. Or can it?**

It can. A sandbox must not be able to connect to the ports its node listens on, and NetworkPolicy cannot enforce that. What a sandbox finds there is the kubelet, which asks for credentials, sshd, and above all any node agent that a DaemonSet puts on the pool. DaemonSets usually tolerate the sandbox pool's taint, and many of their agents listen without authentication.

On nodes whose boot you control, such as an EKS node group with your own launch template, host firewall rules installed before the kubelet starts close the gap. On GKE the nodes' boot is not yours and Dataplane V2 leaves every node's ports reachable, so keep DaemonSets whose agents listen without authentication off the cluster or off the sandbox pool.